**Why provide the documents and not ask for file-by-file summaries**

A stack of separate summaries tells a lawyer what each file says, but it doesn't show what the files reveal together. A vendor's habit of blaming the client for delays, for example, becomes meaningful when set against email response times and the contract's terms. Supplying the discovery documents to Claude is what makes this record-wide pattern finding possible, taking the analysis beyond one file at a time.